"Claude for Marketing Ops and Analytics", an on-demand webinar from Anthropic, walks through a campaign ops intake process built with Claude Cowork and described as fully automated. Its example is a webinar build that completes steps across multiple systems, using systems like Slack, Salesforce, HubSpot and Goldcast. The intake process is one of the two workflows that the webinar teaches.